**Routing the Claude apps gateway to Foundry deployments or non-US Bedrock regions**

An administrator who sends Claude apps gateway traffic to a Microsoft Foundry deployment name, an Amazon Bedrock provisioned-throughput ARN, a non-US Bedrock region, or an AWS GovCloud (US) Bedrock region has to tell the gateway how model IDs translate for that upstream (inference provider). The place to do so is the `models` block of `gateway.yaml`, which is mandatory for those setups and can be left out otherwise. The same admin-curated list is what the gateway returns from its `/v1/models` endpoint.